**Q: I filter my Bedrock session events on `agent.tool_result`, assuming all built-in tool results land there, but lots of calls seem to have no result. What am I missing?**

You're missing `user.tool_result`. In Managed Agents sessions on Amazon Bedrock (beta), a tool call that goes to the sandbox normally receives a `user.tool_result` event rather than an `agent.tool_result` event. That stays true even when the sandbox fails to start or stops answering.

`agent.tool_result` is for calls the service ran or ended itself, such as a memory tool call or a built-in tool call that was interrupted or denied. Handle both types when you list events from `GET /anthropic/v1/sessions/{session_id}/events`. Despite the `user.` prefix on one of them, clients cannot send either event.